**Q: So if someone types "Python functions" into my script tool and I ask Claude which genre it is, does that same reply include the script? I figured it all came back at once.**

No, a routing workflow splits classification and generation into separate calls. In this example, your server first sends a prompt asking Claude to place "Python functions" into one of the listed genres: Educational, Entertainment, Comedy, Personal vlog, Reviews or Storytelling. Claude returns the assistant message "Educational".

Your server then takes that result, selects the educational prompt template, and sends Claude that prompt for the topic of Python functions. The actual script comes back in response to this second request.